An events coordinator at a software company comes back from a trade show with a spreadsheet of attendee emails and company domains. Her sales lead wants to know which of these people are worth calling. She has no search criteria to offer, only the names already in hand.

The prospect skill in the Common Room plugin, a partner-built plugin in Anthropic's knowledge-work-plugins GitHub repository, covers this case with List Mode. The skill usually builds lists from criteria such as industry or company size. List Mode instead qualifies a list the seller brings. It applies when the seller pastes or attaches emails, LinkedIn URLs or domains in place of criteria, for example event attendees, webinar registrants or inbound domains. She can paste or attach her attendee list and ask Claude to "qualify this attendee list", one of the skill's trigger phrases.